Before connecting the analytics team's Google Cloud project to Claude, Elena, a Slack workspace admin, wanted to tell the team where Claude's proof of identity goes and which identifiers would show up on their side.

Claude Tag uses a signed identity token, a JWT, in place of a stored credential. Anthropic sends it only to the destinations connected in **Federated agent access**: a gateway, an AWS role, a Google Cloud identity or an authorization server.

The token names the organization and the agent, in `sub` and again in `tenant` and `agent_id`. When a request comes from Slack, the `slack_workspace_id` and `slack_channel_id` claims can also carry the Slack workspace and channel IDs to that destination. Elena tells the team to expect organization and agent IDs, and possibly the Slack IDs, which some requests omit.